Agents and hooks are parts of a Claude plugin that run code. They can run commands on the user's computer when Claude Code is running there, and also in Cowork sessions on that computer. Chat skips both agents and hooks, with one exception: a conversation with the unified Claude experience, which combines chat and Cowork, does not skip them.